Oskar, a security-tools developer, delegates searches to helper agents in Claude Code. Reading a transcript, he spots an unfamiliar final step in which the helper turns in its report, and he cannot find that step in his older sessions.

That step is the built-in `SubagentHandback` tool. A subagent is an agent with its own context window that handles a task, and this tool delivers its final report to whichever conversation receives that subagent's result. The classifier reviews the report before it is delivered. `SubagentHandback` is provided only in auto mode, to most subagents other than forks, and it requires Claude Code v2.1.271 or later. Oskar's older sessions would lack it if they ran outside auto mode, on an earlier version, or with forks.